**GitHub Actions federation rules: two safety conditions**

A workload identity federation (WIF) rule in the Claude Admin API decides which GitHub Actions tokens map to a service account. When it matches the main branch, it is safe only under two conditions. `"event_name": "push"` has to stay among the matched claims, because outsiders can start some other events on main. The main branch also has to be protected, because every job started by a push to main satisfies the rule. Creating the rule with `client.beta.organization.federation.rules.create()` in Python requires an `org:admin` OAuth token.

```python
match={"audience": "https://api.anthropic.com",
       "claims": {"repository_id": "<repo-id>", "repository_owner_id": "<owner-id>",
                  "ref": "refs/heads/main", "event_name": "push"}}
```